A product manager, Hana, missed a planning call and would like an AI assistant to find it and tell her what was decided, without her hunting for a file. Her developer colleague asks how such an assistant would get from her question to the meeting's content.

The Recording & Transcription guide in the Zoom plugin, a partner-built Claude plugin in Anthropic's knowledge-work-plugins repository, describes an MCP agent flow with four steps:

1. The agent invokes a search tool.
2. MCP searches meetings or recordings by context.
3. MCP retrieves transcript-capable recording details.
4. The agent fetches the transcript file or uses the returned summary context.

This is the guide's agent mode, served by the `zoom-mcp` skill. The last step offers two options, so the agent can work from the full transcript file or from the summary context that came back.